**Q: Since my MCP client is written in Kotlin, it can only launch servers packaged as JARs, right?**

No. The Kotlin client in the Model Context Protocol (MCP) "Build an MCP client" tutorial can launch three kinds of server file. Its `suspend fun connectToServer(serverScriptPath: String)` reads the file extension and builds the launch command from it:

```kotlin
val command = buildList {
    when (serverScriptPath.substringAfterLast(".")) {
        "js" -> add("node")
        "py" -> add(if (System.getProperty("os.name").lowercase().contains("win")) "python" else "python3")
        "jar" -> addAll(listOf("java", "-jar"))
        else -> throw IllegalArgumentException("Server script must be a .js, .py or .jar file")
    }
    add(serverScriptPath)
}
```

A `.js` file runs with `node`, a `.jar` file runs with `java -jar`, and a `.py` file runs with `python` on Windows or `python3` on other systems. The script path is appended as the final argument. Any other extension throws an `IllegalArgumentException` with the message shown above.